**Annotated module: one Python helper for three key providers**

An administration tool for Claude Platform may need to register a customer-managed encryption key (CMEK) from any supported provider. In the Python SDK, the Admin API method `client.organization.external_keys.create()` stays the same in every case and only `provider_config` changes, so the differences fit in three small functions.

```python
def aws_config(arn):
    return {"type": "aws", "kms_arn": arn}

def gcp_config(resource_name):
    return {"type": "gcp", "key_name": resource_name}

def azure_config(vault_uri, key_name, tenant_id):
    return {
        "type": "azure",
        "vault_uri": vault_uri,
        "key_name": key_name,
        "tenant_id": tenant_id,
    }

def register(client, name, config):
    external_key = client.organization.external_keys.create(
        display_name=name, geo="us", provider_config=config
    )
    return external_key.id
```

**`aws_config`.** AWS KMS keys are identified by ARN, which goes in `kms_arn`.

**`gcp_config`.** Google Cloud KMS expects the full key resource name in `key_name`, laid out as `projects/<your-project-id>/locations/<region>/keyRings/<your-keyring-name>/cryptoKeys/<your-key-name>`.

**`azure_config`.** Azure Key Vault takes three values besides the type: the vault URI (`https://<your-vault-name>.vault.azure.net/`), the key name, and the tenant ID of the vault. The field `key_name` appears for two providers with different contents. For Azure it holds the key name, and for Google Cloud it holds the whole resource path, which is why the helpers give their parameters different names.

**`register`.** The create response is an object of `"type": "external_key"`, and its `id` looks like `ekey_<id>`. The function returns that value because the two later calls, validating the key and attaching it to a workspace, both take it. The attach call, which can't be undone, additionally needs a workspace ID, recognizable by its `wrkspc_` prefix.